The Model Context Protocol (MCP) Skills Extension, SEP-2640 (created 2026-04-23, Final status), has no dependencies beyond the base MCP Resources primitive. One detail varies with the protocol version. In versions 2026-07-28 and later, results of `skills/list`, the method that enumerates the skills a server serves, additionally carry the base protocol's list-caching attributes, which come from SEP-2549.